Saved token counts go stale when a workload changes model generations. Text measured on a model earlier than Claude 4.7 becomes roughly 30 percent more tokens on Claude 4.7 and later models or on Claude Mythos Preview, which have a newer tokenizer. The percentage is approximate and shifts with the content and the shape of the workload. The fix is to run each prompt through `messages/count_tokens` again, with `model` set to the model planned for use.